**Picking up a multi-agent job where it stopped**

Nadia had Claude Code migrating a large test suite with several agents working on separate parts. Most had finished when she stopped the job to leave for a meeting. She dreaded launching the whole thing again and waiting for completed work to be repeated.

Her job was a workflow, and workflows can be resumed. Claude Code 2.1.345, released December 10, 2026, added a way to resume workflows that failed or that the user stopped. Nadia opens `/workflows` and presses `p` to resume hers.

Agents that had already finished don't run again, so the completed parts of her migration are not repeated. The same key works when a workflow ended because it failed rather than because she stopped it. She needs version 2.1.345 or later, which `claude --version` reports.